**When `$CLAUDE_PROJECT_DIR` isn't a checkout**

A hook command in a Claude Code self-hosted session with several repositories may find that its project directory variable points to a folder holding all the checkouts instead of one repository. In that layout the session starts in the containing per-session directory, so every repository's `.mcp.json` stays unloaded and none of their `.claude/settings.json` files act as project settings. Either of two runner configurations in self-hosted environments (public beta, Team and Enterprise) produces it: using a `checkout` hook, or setting `--capacity` higher than one.